The Daloopa plugin for Claude lists six skills under "What's included" on its Claude marketplace page. In the order shown, they are `build-model`, `bull-bear`, `capital-allocation`, `comp-sheet`, `comps` and `dcf`. Each name appears with a one-line description of the task it handles, and the listing presents the whole set as financial analysis skills powered by Daloopa's institutional-grade data.